# Comparison: timeouts, connection failures, and stream errors in three Claude SDKs

Porting Claude API code among Python, TypeScript, and C# requires care with failures that don't map to a single HTTP status. Four situations are worth separating. A client timeout means the SDK stopped waiting. An early connection failure happens before any response arrives. A stream error event is an error delivered inside a stream. A dropped stream is a connection lost partway through.

| Situation | Python | TypeScript | C# |
| --- | --- | --- | --- |
| Client timeout | `APITimeoutError` | `APIConnectionTimeoutError` | `TaskCanceledException` |
| Early connection failure | `APIConnectionError` | `APIConnectionError` | `AnthropicIOException` |
| Stream error event | `APIStatusError` | `APIError` | `AnthropicSseException` |
| Dropped stream | `httpx2.TransportError` | Depends on the call | `IOException` |

In Python and TypeScript, `APIConnectionError` includes client timeouts. C# uses .NET's own `TaskCanceledException` from `System.Threading.Tasks` for them, and .NET's `IOException` from `System.IO` for a drop.

Python's `httpx2.TransportError` comes from the SDK's HTTP library and applies to streams that stall as well as those that drop. TypeScript gives `AnthropicError` when the stream came from `client.messages.stream()`, and the runtime's own error, such as `TypeError`, when the call used `stream: true`.

The broad classes have gaps. `APIError` in Python and TypeScript covers error responses and every situation above except the dropped stream. `AnthropicException` in C# misses both the dropped stream and the client timeout.

Mid-level classes differ too. Python's `APIStatusError` takes every error response along with stream error events. C# divides that ground between `AnthropicApiException` for error responses and `AnthropicSseException` for events, with `AnthropicServiceException` catching both. For a status that has no class, such as 402, Python code compares `status_code` on `APIStatusError`, and TypeScript code compares `status` on `APIError`.